**How breaking changes reach callers of a scheduled task's API trigger**

Code that starts Claude Code cloud scheduled tasks over HTTP depends on a research preview, so its token semantics, rate limits, and request and response shapes are not fixed. A breaking change is released under a new dated beta header version. Callers get a migration window because the two previous header versions that are most recent keep working. The version is sent in the `anthropic-beta` header of the POST to the task's `/fire` endpoint, and the endpoint ships under the value `experimental-cc-routine-2026-04-01`.